**Two misses out of 39 added up to a 38% premium**

Relying on background refreshes to survive idle time carries a risk that showed up in Anthropic's Claude Sonnet 5.5 triage runs. In a session paused 6 minutes before each turn, the cache lapsed ahead of two turns. Cache writes reached 214,000 tokens where sibling runs stayed at 80,000 to 85,000, and the bill ended 38% above the paired 1-hour session. The cause was timeouts on 2 of its 39 keep-alive requests, the extra calls meant to renew the 5-minute prompt cache.